Consider an agent on Claude Opus 5 that has both a build and a test run in progress. Something has to execute the two jobs, remember that both calls are unfinished, wait for them, and deliver a `tool_result` for each as it completes. On the Messages API all four tasks fall to the developer's application, since the API neither measures a timeout nor reports running calls. That division of labor belongs to async tools, the feature on select models for answering a slow call first and sending its outcome afterward.